# Annotated setup: one shared Claude API client for a PHP project

This walkthrough builds a client with the Anthropic PHP SDK and comments on each part. The project needs PHP 8.1.0 or newer.

**Part 1: the packages**

```bash
composer require "anthropic-ai/sdk" "guzzlehttp/guzzle:^7"
```

One command adds both the SDK (`anthropic-ai/sdk`) and version 7 of the Guzzle HTTP client.

**Part 2: the client**

```php
use Anthropic\Messages\Model;
use Anthropic\RequestOptions;
use GuzzleHttp\Client as GuzzleClient;

$myStreamingClient = new GuzzleClient(['stream' => true]);
$client = new Client(
    requestOptions: RequestOptions::with(streamingTransporter: $myStreamingClient),
);
```

- The alias `GuzzleClient` distinguishes Guzzle's `Client` class from the SDK's `Client`.
- `['stream' => true]` creates the Guzzle instance for streaming.
- `streamingTransporter` is the request option that accepts a streaming-capable client implementing PSR-18, the PHP standard for HTTP clients. Setting it is optional when Guzzle is the client that the SDK discovers, since the SDK then configures streaming automatically.
- Because the options go to the constructor, they are the default for all requests from `$client`. Options such as `maxRetries`, `timeout` and `streamIdleTimeout` are set the same way.

**Part 3: a setting for one call**

```php
$result = $client->messages->create(
    maxTokens: 1024,
    messages: [['role' => 'user', 'content' => 'List three uses for basil.']],
    model: Model::CLAUDE_OPUS_5_6,
    requestOptions: RequestOptions::with(timeout: 60),
);
```

The argument name is again `requestOptions:`, and the value again comes from `RequestOptions::with(...)`. Its position on the method call limits the 60-second timeout to this request.